**Sample numbers and daily figures for a Claude directory plugin**

Numbers seen for a freshly published plugin in the Claude directory developer portal may not be real: until usage is recorded, they are samples, flagged by the label **Preview**. Real figures are not live either, since they are calculated once daily in UTC, with a displayed date showing how far the data extends. A developer can pick a window of up to 90 days and export the figures as CSV. All of this describes the plugin's **Usage** tab.